**Some of my idle Claude Code background sessions got stopped while my machine was short on memory. I thought pinned ones were untouchable?**

Pinned sessions are stopped later than the others, but they aren't exempt. The supervisor is the background service that runs the sessions listed in agent view (`claude agents`, in research preview). When memory on the host stays low, it stops idle background sessions on its own to free resources. If stopping those other idle sessions freed nothing, the supervisor goes on to stop idle pinned sessions as well. A pinned session that is sitting idle can therefore be stopped under sustained low memory.